When a prompt you wrote for Claude gives outputs that are less reliable or lower in quality than you need, the remedy is refinement in rounds. A basic version comes first, its performance gets evaluated, and specific techniques are then applied in a systematic way to improve it. Claude Academy's course Claude with Google Cloud's Vertex AI calls this improvement of an existing prompt "prompt engineering."